# Choosing a metric for a re-predicted binder complex

This guide follows the thresholds reference of the binder-gauntlet skill in anthropics/life-sciences, which lists conventions for judging designed binder–target complexes.

**To sort likely binders from non-binders,** ipTM (also written i_pTM), an interface confidence score, serves as a binary predictor. ipSAE, an interface-restricted pTM computed from the predicted aligned error (PAE) matrix, is another option, and higher values are better. Citing Dunbrack (bioRxiv 2025) and Overath et al. (bioRxiv 2025), the reference reports that AlphaFold3 ipSAE_min gave 1.4× the average precision of ipAE across 3,766 lab-tested designs. It works best combined with physics descriptors, and its performance varies by target.

**To rank designs by affinity,** confidence filters are the wrong tool, because they are pass/fail enrichers. The reference quotes, with the BindCraft paper (Pacesa et al., Nature 2025) as its citation, that ipTM "does not correlate with the interaction affinity". The Adaptyv EGFR competition organisers' round-2 analysis found no significant correlation between measured KD and any ranking metric: ipTM, iPAE or ESM2 pseudo-log-likelihood.

**To ask whether two models of one complex share a pose,** use DockQ (Basu & Wallner, PLoS One 2016; also DockQ v2). Its CAPRI classes are high at ≥ 0.80, medium at ≥ 0.49 and acceptable at ≥ 0.23.

**To judge binder RMSD against the design model,** expect about 1–2 Å, which is what solved de novo complexes achieve. Gainza et al. (Nature 2023) reported 0.8 and 2.0 Å backbone RMSD for two co-crystals, Pacesa et al. reported 1.7 Å for BBF-14, and Cao et al. (Nature 2022) reported 0.6–2.5 Å over five complexes. AlphaFold2 with target template plus initial guess reproduced 5/5 previously solved minibinder complexes to ≈ 1–2 Å (Bennett 2023).